**Does Claude in Chrome just click whatever it wants?**

No. By default, Claude in Chrome asks you before it takes a sensitive action, and you can approve or deny each one individually. Claude reads, clicks and navigates websites alongside you in Chrome, and this check keeps you in control of the sensitive steps. If a proposed action isn't what you want, deny it. The approval step works best when you read what is being proposed: on sensitive sites, review the actions before approving them and narrow what Claude can act on, because on the web Claude can see anything you have access to.